Leilani is a researcher with three Claude Code sessions: one on her laptop, one in the cloud, and one on a lab workstation. When she types `/list-agents` on the laptop, the command works, but neither remote session is shown.

Cross-session messaging lists sessions beyond the current machine under specific conditions tied to Remote Control:

- **Cloud session**: it appears only while the current session is connected to Remote Control.
- **Session on another of your machines**: it appears only when it runs with Remote Control and the current session is connected as well.

Leilani first connects her laptop session to Remote Control, which needs a claude.ai sign-in as the session's active authentication. That meets the condition for the cloud session. The workstation session must also run with Remote Control before it is listed.